**Anthropic Python SDK 0.x to 1.x: where's the migration guide?**

*Link, please. I checked the Claude model migration docs and that doesn't seem to be it.*

The guide you want is `MIGRATION.md` on the `main` branch of the `anthropics/anthropic-sdk-python` repository on GitHub:

```
https://github.com/anthropics/anthropic-sdk-python/blob/main/MIGRATION.md
```

That file covers upgrading the Anthropic Python SDK package from a 0.x release to 1.x. The model migration pages you looked at are per-model guides, organized around a target Claude model, so they address a different job. Treat `MIGRATION.md` as the authoritative change list for this major-version upgrade, and go with it if some other upgrade document says something different.